**The "billing" route prompt in the Claude Cookbook routing example**

"billing" is one of four keys in the Python `support_routes` dictionary, which maps team names to prompts in the Claude Cookbook recipe "Basic workflows" (December 19, 2024). Its prompt casts the model as a billing support specialist and, after fixing the opening words, gives these instructions:

```
2. First acknowledge the specific billing issue
3. Explain any charges or discrepancies clearly
4. List concrete next steps with timeline
5. End with payment options if relevant

Keep responses professional but friendly.
```

Payment options are conditional, appearing only when they are relevant. The prompt is part of a sample implementation, not production code.